Wanting a tolerant parser, a developer at a restaurant group wrote a helper that strips every unfamiliar JSON key at any depth before the Claude review service scans a request. The scanner then missed text inside tool calls.

Tolerance is right for Inference hooks (Claude Enterprise organizations only), since the protocol gains fields over time. An AI security server must never reject a request because a field or block type is new to it. It passes over unknown fields anywhere in a frame, unknown `metadata` keys, new `source.application` values, content blocks whose `type` it does not recognize, and messages whose `role` is neither `user` nor `assistant`. The helper went too far in one place. The arguments of a tool, found in `input`, are not protocol fields and must be scanned in full. The stripping should leave `input` untouched.